**We run Claude Enterprise, and I keep seeing "conversation content" mentioned in connection with the Compliance API. Is that just the chat messages, or is there more to it?**

It is broader than chat messages. In the Claude Compliance API, conversation content consists of three things: chats, uploaded files and projects. Anthropic describes this content as coming from Claude Enterprise. Conversation content is one of the two kinds of data to which the API gives programmatic access. The other kind is activity events, such as logins, which Anthropic describes as spanning both Claude Enterprise and the Claude Platform, whereas conversation content is tied to Claude Enterprise.